An organization owner in Claude for Government often needs two answers: how people in the organization are using Claude, and how fast the credits are being used up. Both come from the Analytics page of the organization admin portal. There the owner can follow request counts, token counts, spend, the number of active users, the top users and the credit balance as they change over time. For reports, the same data downloads in CSV format.